A chief operating officer receives a vendor proposal with a delivery date far earlier than her own engineers predicted. Before dismissing it, she looks for any documented case of a gap that wide.

Anthropic's case study on Headstart contains one. Headstart is an AI-native software development company that uses Claude to write most of its client code. According to the case study, using Claude lets Headstart quote clients timelines that are 10x faster than industry standard and consistently deliver on them. It gives a specific project as an example: the client's CTO (chief technology officer) estimated that the work would take 4-8 months, and Headstart completed it in two weeks. The comparison is between Headstart's actual delivery time and the CTO's estimate, for one project that the case study called recent.